# Review comments on a team runbook for Claude Code cross-session messaging

Cross-session messaging lets Claude send text from one of your Claude Code sessions to another. A draft runbook about it contained four statements that needed correction.

> "Always run `/list-agents` before asking Claude to send a message."

Make this optional. Claude works out a message's target by itself. The command is for a person who wants to see which sessions Claude can reach.

> "The first line always shows this session's name."

Write "when present". That line holds the name other sessions use to message this one, but it can be absent. While the session is connected to Remote Control, the line is dropped unless you typed the name at this terminal, with `--name` or with `/rename` and the name, since launching or last resuming the session.

> "An `(unnamed session)` row means Claude can't find that session."

The row only reflects what the output hides. During a Remote Control connection, `/list-agents` withholds local working directories and any name Claude Code can't attribute to a person, and output that lists anything ends with a note that details were withheld. Claude's own view when searching for a target is unaffected. To get a visible name, run this at that session's own keyboard with an unused name:

```text
/rename api-worker
```

> "Two sessions with the same name can't be messaged."

They can. A name is enough for delivery when exactly one live session answers to it. When several share it, or Claude Code couldn't check everywhere your sessions run, Claude gives each row of its listing a short identifier and puts that identifier in the address.